A freelance engineer has inherited a client's blockchain project. She needs to take stock of the endpoints already set up, look closely at one of them, add a new one for testing and remove one that the client has abandoned. She also wants to see which chains are on offer.

The QuickNode connector for Claude, available in the Claude marketplace, has a tool for each step:

- `list-endpoints` for the inventory
- `get-endpoint` for a single endpoint
- `create-endpoint` for the new one
- `delete-endpoint` for the abandoned one
- `list-chains` for the chains

The chain list is useful because QuickNode's listing says endpoints can be managed across 80+ chains and 135+ networks. With the connector added, she makes these requests to Claude in natural language.